**Troubleshooting: a Claude API telemetry destination fails after credential rotation**

*Symptom.* A scheduled job rotates the credentials stored in the headers of an OpenTelemetry destination, the setting that tells the Claude API where to deliver spans. Some time afterward, spans stop arriving in the observability platform.

*Confirm it.* Open the OpenTelemetry settings page in the Claude Console. If the destination's **Delivery** column says **Failing**, hovering over it reveals the last error.

*Likely cause.* The job authenticated to the Admin API with an API key. On the Claude API, a Console Admin API key is never accepted for changes to destinations, and other API keys are refused by default. After a refusal, the old credentials stay on the destination. The failure shows up once the observability platform revokes those old credentials.

*Fix.* Have the job send an `org:admin` token for a service account with the admin role. For a manual repair, you can instead sign in to the `ant` CLI as an admin and update the destination.

*Clean up after a manual repair.* If you signed in with `--profile`, that profile is now active. Any SDK client or `ant` command that names no profile will use it, except when `ANTHROPIC_API_KEY` is set. Run `ant profile activate` with the earlier profile to go back; its name appears in the sign-in output.

*Verify.* In a covered workspace, send a Messages API request or start a Managed Agents session. Allow about a minute for **Delivery** to show **Healthy**, then look for new spans under `service.name` = `claude-platform`.